**Do I have to build a success message for clicks myself, and what shape does the cursor result take?**

No message is needed: in a TypeScript driver for the beta computer toolset, `left_click` can return nothing and Claude reads "Clicked." The `cursor_position` method resolves to `{ x, y }`, typed `BetaComputerCursorPositionResult`, and `screenshot` resolves to `{ data, mediaType: "image/png" }` with base64 image data.

```typescript
protected override async cursor_position(
  ctx: BetaToolsetCallContext,
  input: BetaComputerCursorPositionInput
): Promise<BetaComputerCursorPositionResult> {
  const { x, y } = await this.display.cursor();
  return { x, y };
}

protected override async key(
  ctx: BetaToolsetCallContext,
  input: BetaComputerKeyInput
): Promise<void> {
  await this.display.press(input.text, input.repeat ?? 1);
}
```

With `input.repeat ?? 1`, `key` presses once when no count is sent. `display` is your own desktop wrapper. If screenshots differ in size from the display, convert the cursor position to screenshot pixels first.